A finance manager supporting a buyout team keeps retyping long requests to Claude, and today he needs tables showing how returns shift under different assumptions. He asks whether there are shortcuts.

The Private Equity plugin for Claude provides slash commands, short typed commands beginning with a slash. Its marketplace listing shows six:

```
/ai-readiness   Scan the portfolio for the highest-leverage AI opportunities
/dd-checklist   Generate a due diligence checklist
/dd-prep        Prep for a diligence meeting or expert call
/ic-memo        Draft an investment committee memo
/portfolio      Review portfolio company performance
/returns        Build IRR/MOIC sensitivity tables
```

For today's job he uses `/returns`, which builds sensitivity tables for IRR (internal rate of return) and MOIC (multiple on invested capital). When his colleagues want to see how the fund's companies are performing, `/portfolio` is the matching command.